Before adding anything to Claude, a graduate student in urban planning likes to know which tools it brings along. She records advisor meetings and field interviews on a wearable and is considering a plugin that would make those conversations available to Claude, so she looks for its tool list first.

The plugin is Areta, which, by its Claude marketplace listing, turns conversations captured with a wearable into memories a person can return to. The listing names five tools:

```
fetch_transcript
get_live_context
list_memory
search_memory
read_memory_notes
```

Three of the five names contain "memory": `list_memory`, `search_memory` and `read_memory_notes`. The other two are `fetch_transcript` and `get_live_context`. The same listing says that Areta lets users search their own memories and those explicitly shared with them, with transcript excerpts to check details. The student can review the list at claude.com/marketplace/plugins/areta before choosing "Add to Claude".